**Adding one piece or a whole set to Claude**

If all you need is a single MCP connector, say for your calendar, or a single skill, say for your weekly report, add it to Claude directly without any package around it. The situation changes when several connectors and skills belong together, as with a team's standard setup or everything needed for one tool. To install and share those as one unit, use a plugin.